An associate at a buyout fund gets more sale documents in his inbox than he can read. He is also expected to find companies on his own and to arrive prepared when a target's managers present next week.

The private-equity plugin in Anthropic's Claude for Financial Services covers sourcing and diligence with four skills. To find targets, deal-sourcing (`/source`) discovers companies, checks the CRM and drafts founder outreach. For the inbox, deal-screening (`/screen-deal`) gives a quick pass/fail on inbound CIMs (Confidential Information Memorandums) and teasers. Once a deal advances, dd-checklist (`/dd-checklist`) provides diligence checklists by workstream, and dd-meeting-prep (`/dd-prep`) prepares him for management presentations and expert calls.

He should type `/screen-deal` rather than `/screen`, because `/screen` belongs to the equity-research plugin and does stock screening.